An agent that runs searches benefits from a model that performs better while spending fewer tokens, and Anthropic reported that combination for agentic search in a February 17, 2026 launch. The new model supported extended thinking and was meant for everyday tasks, with a balance of intelligence and speed. It was named Claude Sonnet 4.6.